Claude for Financial Services has three components. The first is financial data connections, which give Claude access to financial data providers. The second is a set of specialized Skills that cover institutional-grade analysis and frameworks. The third is expert implementation support. The Skills and the support come in addition to the data connections, so the offering covers data access, analysis methods and help with adoption.